**`trust_domain` next to `jwt_issuer`**

`trust_domain` and `jwt_issuer` both appear in SPIRE Server's configuration, yet they are independent for Claude API federation.

```text
server {
    trust_domain = "prod.example.com"
    jwt_issuer   = "https://oidc-discovery.prod.example.com"
    # ...
}
```

`trust_domain` scopes the `sub` claim of a JWT-SVID (the workload's signed JWT), which holds a SPIFFE ID under `spiffe://prod.example.com`. `jwt_issuer` supplies the issuer URL, the place Anthropic goes for signing keys. Anthropic does not require a common hostname between them.